**Before and after at Mercari: individual versus shared**

The description of Yu Nakai's Code w/ Claude 2026 session sets up a contrast between what belonged to individuals at Mercari and what came to be shared by teams. The session was titled "Toward human-on-the-loop: How Mercari is transforming our software development into AI-native".

**The starting position, as the description reported it**

- Every employee, a full 100%, used AI.
- AI was involved in 70% of production code.
- Despite that level of adoption, expertise had become trapped in individual chat logs.
- Agents were individual-bound, meaning tied to a single person.

**What Mercari built**

Nakai shared how the company created Agent-Spec Driven Development (ASDD) and an Agent Harness. Mercari built these to move from Human-in-the-Loop, its earlier way of working, to Human-on-the-Loop, the approach named in the session's title.

**The position afterward**

According to the description, ASDD and the Agent Harness turned the individual-bound agents into team-shared ones. The change was said to reach across the SDLC, which is short for software development lifecycle.

**How the two sides compare**

The word "individual" appears twice in the description, once for the chat logs that held expertise and once for the agents before the change. The problem that it named was not low adoption of AI but where expertise ended up, and the outcome that it reported for agents was a move from individual-bound to team-shared.